**Finding the right shell config file for Claude Code's default model**

A permanent default model for Claude Code in the terminal is stored in a shell config file, `~/.zshrc` for zsh or `~/.bashrc` for bash, so you first need to know which shell you have. Zsh is the default on macOS and shows up as `/bin/zsh`. Bash is the default on Linux and shows up as `/bin/bash`. The command that prints this path is:

```bash
echo $SHELL
```